`ICustomizedShareRender` is the interface that draws shared screens in the Custom UI video rendering example for the Zoom Meeting SDK on Windows, part of the partner-built Zoom plugin in the anthropics/knowledge-work-plugins repository. The Custom UI manager `pCustomUIMgr` creates it with `CreateShareRender`, using the app's Win32 window and that window's client rectangle. The object then receives an event listener through `SetEvent` and stays hidden through `Hide()` until a participant shares.

```cpp
ICustomizedShareRender* pShareRender = nullptr;
RECT rc;
::GetClientRect(hMyWindow, &rc);
pCustomUIMgr->CreateShareRender(&pShareRender, hMyWindow, rc);
pShareRender->SetEvent(&myShareEventListener);
pShareRender->Hide();
```